# Briefing for Team and Enterprise Owners and Admins: Claude Science in Claude

**What changed.** The standalone Claude Science desktop app is closed. Access ended on December 16, 2026, with Enterprise access ending on January 8, 2027. Claude Science now lives in Claude, where people turn it on and no longer install a separate Claude Science app.

**First action: enable it for the organization.** On Team and Enterprise plans, an Owner turns Claude Science on first. The setting is in **Organization settings > Claude Science**, at claude.ai/admin-settings/claude-science. After that, members turn it on at claude.ai/science. This sequence replaces installing the old app on macOS, Windows, or Linux.

**Second action: check whether members can bring their work over.** Former users of the desktop app add their app work to Claude at claude.ai/move-claude-science, and the same page gives answers about moving. On Team and Enterprise plans, an admin may need to allow the move before members can do it. If a member reports being unable to add their work, check this permission.

**What to tell members about Specialists.** Specialists that members made in the desktop app arrive in Claude as plugins, provided that the member adds their app work through claude.ai/move-claude-science. This transfer doesn't happen in an organization that has HIPAA compliance enabled.

**Suggested order**

1. An Owner turns on Claude Science in Organization settings.
2. An admin allows moving app work, if that is needed.
3. Each member turns on Claude Science at claude.ai/science.
4. Former app users go to claude.ai/move-claude-science.